A department chair has finished a curriculum overview that she drafted with AI help. It reads well, yet she hesitates before sending it to her team and cannot say exactly what is left to check.

Two closing questions from Claude Academy's AI Fluency for K-12 Educators course address that hesitation. They come at the end of Part II of the "End-to-end 4D workflow" exercise, in which an educator applies Delegation, Description, Discernment, and Diligence to a real task. The first asks whether she would put her name on the final output. The second asks whether she needs to be transparent with anyone about how it was produced. She answers both in the notes she keeps while working, so her decision about standing behind the overview and about telling her team how it was made becomes part of her record.